**Q: What goes on a competitive landscape slide when I use the Pitch Agent's pitch-deck skill?**

A: The skill's content mapping reference, `slide-templates.md` in Anthropic's anthropics/financial-services GitHub repository, describes the typical layout as a comparison table in which each competitor gets a column. The rows come in two kinds. Feature or capability rows show what each company offers, and financial metric rows cover revenue, growth and market share, if those figures are available. Alongside the table, the slide usually carries key observations or notes on positioning. The file presents this as a common pattern and says a specific template may vary, so the template's actual structure is the one to follow.